**Web Fetch routed through your MCP server: what limits a fetch**

Web Fetch in Claude Desktop on third-party (3P) still appears to Claude and to users in the Claude and Code tabs after you route it through your own MCP server with `replacesBuiltinTools`, for example `"replacesBuiltinTools": { "WebFetch": "fetch_page" }`. What changes is who controls access. Your server decides which hosts it reaches, including private addresses and redirect targets. Neither the sandbox nor the egress allowlist, `allowedEgressHosts`, limits these fetches, even while the list is unset or empty.